**Audit instructions for Claude design prompts**

Audit instructions are layout checks written into the initial prompt when creating brand assets with Claude. An example is: "Make sure no elements overlap, nothing extends past the bleed area, all text stays within safe margins, and the QR code has clear space around it." They prompt Claude to review its work thoroughly on the first attempt, which reduces the need for revisions.